Agent Skills, modular packages of instructions and resources that Claude uses automatically when relevant, are available across Claude's agent products. Those products include the Claude API, Claude Code, claude.ai and Claude Managed Agents. What holds for Skills on the Claude API also holds on the cloud platforms that offer Skills, with exceptions in two areas: sharing scope and each platform's availability.